How should results be returned when Claude asks for two things at once, say a `get_weather` lookup and a `search_database` query in the same Claude API response? Deal with both calls first, and only then move the conversation forward. One `user` message holds both tool results. The same rule covers any number of requested tools and is how the Claude API expects multiple tool calls to be answered.